**A Managed Agents custom tool that fell back to `always_allow`**

A custom tool set to `always_ask` or `auto` in Claude Managed Agents can return to the default `always_allow` with no warning. It happens when an update resends the tool's definition, perhaps to edit its description, and omits the policy line. Keep that line in the resent definition, beside `input_schema`:

```json
"permission_policy": { "type": "always_ask" }
```

The stored policy is not carried over for you, because an update replaces `tools`.